Viktor maintains a fleet of Macs, Windows PCs and Linux workstations, and wants to know which certificate authorities count when the app fetches his company's plugin repository. Results differ between machines.

When Claude Desktop on 3P clones a git plugin marketplace (the repository with the `marketplace.json` catalog), the answer depends on git's setup:

- If git's system-level configuration names a certificate file in `http.sslCAInfo`, Claude Desktop gives git a copy of that file without the certificate authorities that Claude Desktop distrusts.
- With Apple's git on macOS, Claude Desktop does the same with git's default certificate file, and git still accepts a certificate that macOS itself trusts.
- In other cases, such as where git uses the certificate store of Windows or Linux, Claude Desktop doesn't change what git trusts.

Where git uses the copy, a marketplace can stop syncing if its host's certificate leads only to a distrusted authority.